**The swift-lsp Plugin for Claude Code**

Anthropic keeps its own plugins for Claude in the GitHub repository `anthropics/claude-plugins-official`, which also hosts the `claude-plugins-official` marketplace for Claude Code. Within that repository, the `/plugins` folder is reserved for internal plugins that Anthropic develops and maintains. One of them is swift-lsp.

The job of swift-lsp is to provide the Swift language server to Claude Code. A language server is a separate program that understands a programming language and supplies information about code written in it. The server in this case is SourceKit-LSP, and through it the plugin gives Claude Code code intelligence for Swift projects.

Only one file extension is listed as supported: `.swift`. A Swift project's `.swift` files are therefore the files that the plugin covers.

SourceKit-LSP arrives as part of Swift itself. It is included with the Swift toolchain, so installing Swift on a machine also supplies the server that swift-lsp relies on. Once that installation is finished, a command named `sourcekit-lsp` should be available in the PATH, the list of directories that a shell searches when it looks for a command.

The plugin's README points readers to two places for more information: the SourceKit-LSP repository on GitHub (https://github.com/apple/sourcekit-lsp) and the Swift website (https://www.swift.org/).